**Q: We're a fairly large company and my boss asked me to look into Claude via AWS AI Factories. My understanding is that we'd have to build and run the whole deployment ourselves, since it sits in our building. Is that right?**

No, the work is divided differently. With Claude via AWS AI Factories, which Anthropic announced on Dec 2, 2026, Claude runs on a dedicated deployment that AWS builds and operates. The deployment is located in your company's own data center, but AWS is the party that puts it together and runs it. Your company supplies three things: the data center space, the power, and the cooling. Keep in mind that the offering is available only in approved geographies.